**Where `organization_on_hold` appears in a Claude API error**

When a call to `GET /v1/models` on the Claude API fails with one of the List Models endpoint's own errors, the HTTP status is 400 and the identifying string is in the response body. A client checking for `organization_on_hold`, or for the other specific code, `claude_code_key_creator_not_member`, opens the `error` object, then its `details` object, then the `error_code` field. Written as one path, the location is `error.details.error_code`.